**Why the first response has a call but no result**

A developer defines a weather tool, asks Claude about San Francisco through the Messages API, and gets back a request to run the tool instead of a forecast. This is the normal halfway point for custom tools, the ones listed in the request's `tools` parameter. The response states which tool Claude is calling and with what input, in `tool_use` blocks. Supplying the outcome falls to the developer's code, which makes another request and puts the results there in `tool_result` blocks.